**New to this. Some `thinking` blocks from Claude Fable 5.2 are empty, so can I strip them before the next turn? And what happens if our fallback sends the chat to Claude Fable 5.1?**

Keep them. When you send conversation history to Claude Fable 5.2 through the Messages API, pass the `thinking` blocks, which hold the model's reasoning, back unchanged on every turn. Empty ones are included in that rule.

As for the fallback, Claude Fable 5.1 can't read thinking blocks from Claude Fable 5.2. If a router or fallback moves the conversation to the older model, the API drops those blocks, the request succeeds, and the dropped input tokens aren't billed. Claude Fable 5.1 then works without that reasoning, which can raise cost and latency on the first turn after the switch.